**Counting rows before reporting a score**

An eval runner that has exited may still have left its results incomplete, so a score for a Claude-powered app should not go to the user on the strength of a notification alone. For a `/claude-api hillclimb` round of 25 cases repeated twice, the number to look for is 50, the product of cases and repetitions (N×R). Anything lower means running the identical command again. The count is taken from `vN/results.jsonl`, and the round's `vN/summary.json` must also exist.